A recruiting platform's assistant has a custom tool that scores a large batch of applications over several minutes. It runs as an async tool on the Claude Messages API: the application replies at once with a `tool_result` whose `status` is `"running"`, then sends the scores when they're ready. Now the team plans to hook up a calendar service through the MCP connector, and expects its loop to work unchanged.

The loop is the sample Python program based on the tutorial "Build an async tool loop", and it doesn't cover this. The sample handles the application's own tools and the `wait` tool. It leaves out server tools, the MCP connector and programmatic tool calling. Using any of the three with async tools means adding the extra cases for requests with server tools, such as a last response that has an MCP connector call with no result.